Files from a CMA session's turn can already sit on a sandbox volume even though the record of the handoff never landed. For that reason a missing handoff record is not enough to delete a direct-path Sandbox after a dispatcher restart: if the Sandbox was stored with a workspace claim, it survives. The stored Sandbox object decides whether a claim exists, since the current configuration could have been changed to `0` after creation. The setting in question is `-workspace-claim-size`, and the program applying the rule is `cma-dispatcher` from anthropics/anthropic-cli.